# Questions from a first Plugins API integration

The Plugins API lets a Claude Enterprise organization list, upload, and manage plugins with an Enterprise Admin API key.

**Why does every endpoint return `404`?**
The API may not be enabled for your organization, in which case the endpoints read as nonexistent. The same status is returned for a resource that is not found.

**What does `this endpoint is not supported for this organization type` mean?**
That text comes with a `400` when the organization is not a Claude Enterprise organization. Claude Console organizations cannot use this API.

**What else produces a `400`?**
Invalid input does, and so does an operation that does not apply to the plugin or marketplace. A query parameter that the endpoint does not recognize is also refused, so check parameter names for typos.

**Can request headers cause a `400`?**
They can when the request does not send the `ce-plugins-2026-09-01` beta. Such a request fails if `anthropic-version` is missing or invalid. It also fails if it sends a beta that the API does not recognize, one that your organization cannot access, or two that conflict.

**How do `401` and `403` differ?**
With `401`, the `x-api-key` header is missing or the API does not recognize the key. With `403`, one cause is that the key lacks the required scope. `GET` endpoints accept `read:plugins`, while `POST` and `DELETE` endpoints accept `write:plugins`, and some endpoints also accept other scopes.

**Why does a key with the right scope still get `403`?**
Check whether the target is a member's plugin or personal marketplace. Uploading to it, changing its served version (the version members get), or setting its default returns `403`.

**Can I remove a member's plugin?**
Yes, deleting a member's plugin is allowed.